Over-specific instructions are the usual kind of stale text in a Claude API prompt. They were added to make up for an older model, and they look like "verify twice," "be maximally thorough," a mandatory step-by-step procedure, or a hand-rolled reasoning scratchpad. A newer model, such as Claude Opus 5 given prompts written for Claude Opus 4.8, follows them to the letter. The result is additional tool rounds and additional writing, billed to the developer with no gain in accuracy.